Enumerating workspaces on Claude Platform on AWS is an account-level operation, not something tied to one workspace. Consider a service account whose IAM policy targets a single workspace ARN for inference. To let it list workspaces as well, the policy needs one more `Allow` statement whose resource is `"*"` and whose action is the account-scoped `ListWorkspaces`:

```json
{
  "Effect": "Allow",
  "Action": "aws-external-anthropic:ListWorkspaces",
  "Resource": "*"
}
```